**Planning for nine memory stores? The cap is eight**

A design that gives one agent session nine memory stores won't fit Claude Managed Agents, which is in beta, because a session accepts at most 8. Running the sandbox on your own hosts doesn't call for a different attachment method, since self-hosted and cloud environments attach stores identically. You choose the stores when you create the session by listing them in `resources`, which C# and Go write as `Resources`.